`signal.SIGINT` and `signal.SIGTERM` should both be routed to task cancellation in a Python `EnvironmentWorker`, the Anthropic SDK worker for self-hosted Claude Managed Agents environments. When its task is cancelled, the worker stops its in-flight work item and uploads changed memory files before it exits. For that reason, cancel the task and do not kill the process.

```python
task = asyncio.create_task(worker.run())
loop = asyncio.get_running_loop()
for signum in (signal.SIGINT, signal.SIGTERM):
    loop.add_signal_handler(signum, task.cancel)
with contextlib.suppress(asyncio.CancelledError):
    await task
```